**`created_at` and `updated_at` time filters**

`created_at` and `updated_at` are optional query objects that filter the Claude API compliance endpoint `GET /v1/compliance/apps/chats` by creation time and update time. Each accepts four bounds, written as RFC 3339 date-times:

| Bound | Meaning |
|---|---|
| `gt` | after |
| `gte` | at or after |
| `lt` | before |
| `lte` | at or before |

Using `updated_at.*` filters together with `user_ids[]` is deprecated and is rejected after 2026-09-22.